An engineer at a logistics firm has an agent that saves notes as it works through shipment questions. After many runs, she wants something to look back over what actually happened in those runs, compare it with the saved notes, and put the notes in better order. Dreaming in Claude Managed Agents, which Anthropic announced as a research preview on May 6, 2026, does this job. It is an extension of memory and works from two inputs: the agent's past sessions and its memory store, which holds the saved memory. Dreaming reviews the two alongside each other to find patterns. The output is a reorganized version of that memory. She would need to request access before using it.